# Worked example: verifying an MCP tunnel release with cosign

An engineer is about to deploy a Claude Enterprise MCP tunnel with Docker Compose. The Linux VM meets the host requirements: Docker Compose 2.24 or later, OpenSSL 3, cosign 3 or later, and a user with Docker access and `sudo`.

Three artifacts carry signatures from Anthropic's release workflow: the Helm chart, the `tunnel-gateway` image (the proxy), and the `tunnel-client` image. Docker doesn't check those signatures, and neither do Helm or Argo CD, so the engineer checks them before each install or upgrade.

First, the engineer copies the chart version and three digests from the MCP tunnel releases page. A digest starts with `sha256:`. The registry is the wrong place to get them, because older signed releases pass the signature check too. The digests replace the placeholders in this bash or zsh script:

```bash
(
  set -- \
    --certificate-identity-regexp '^https://github\.com/anthropics/(mcp-gateway|tunnel)/\.github/workflows/publish\.yml@refs/heads/main$' \
    --certificate-oidc-issuer https://token.actions.githubusercontent.com
  for REF in \
    us-docker.pkg.dev/anthropic-public-registry/charts/tunnel@<chart-digest> \
    us-docker.pkg.dev/anthropic-public-registry/images/tunnel-gateway@<gateway-digest> \
    us-docker.pkg.dev/anthropic-public-registry/images/tunnel-client@<client-digest>
  do
    cosign verify "$@" "$REF" > /dev/null &&
      cosign verify-attestation --type slsaprovenance1 "$@" "$REF" > /dev/null &&
      echo "Verified $REF" || exit 1
  done
)
```

Each artifact gets two checks with the same identity and issuer flags. `cosign verify` checks the signature, and `cosign verify-attestation --type slsaprovenance1` checks the provenance. Should the signing identity change, the releases page supplies the new `--certificate-identity-regexp` value.

The result is read by counting `Verified` lines. In this run three appear, so the engineer deploys by those digests. A team using a private registry would copy the release to it. Had fewer than three lines printed, the release would not be deployed, and the engineer would look for the fix under the "Verification fails" troubleshooting entry.